When the settings file exists, the complete parsing example of the plugin-settings skill in Anthropic's plugin-dev toolkit for Claude Code extracts the YAML frontmatter (the block between the `---` markers) a single time into a variable, then reads every field from that variable:

```bash
FRONTMATTER=$(sed -n '/^---$/,/^---$/{ /^---$/d; p; }' "$SETTINGS_FILE")

ENABLED=$(echo "$FRONTMATTER" | grep '^enabled:' | sed 's/enabled: *//')
```

`SETTINGS_FILE` is the path to the plugin's `.local.md` file.